**Q: We have last quarter's formatting note sitting in our agent's memory store, and I want to tuck it away under an archive folder. Do I have to copy it to a new path and delete the original?**

There's no need to copy and delete. In Claude Managed Agents memory stores, the beta feature for memory that survives across sessions, you move or rename a memory by updating its `path`. The regular update call handles it, addressed by the memory's ID. Using the Python SDK:

```python
client.beta.memory_stores.memories.update(
    mem.id,
    memory_store_id=store.id,
    path="/archive/2026_q1_formatting.md",
)
```

Over HTTP, that is `POST /v1/memory_stores/{memory_store_id}/memories/{memory_id}`. The same call also accepts `content`, so you can revise the text during the move if you want to.